**Checking a role's permissions from the terminal**

To read a role's granted permissions from a shell, set `RBAC_ROLE_ID` to the role's ID and `ANTHROPIC_API_KEY` to the API key, then run this request against the Claude API:

```bash
curl https://api.anthropic.com/v1/organizations/rbac_roles/$RBAC_ROLE_ID/permissions \
    -H 'anthropic-version: 2026-10-21' \
    -H "Authorization: Bearer $ANTHROPIC_API_KEY"
```

One header names the API version and the other carries the key as a bearer token. What this command calls is the List RBAC Role Permissions endpoint (RBAC stands for role-based access control), which works only for organizations on Claude Enterprise.